A badge on a Claude Data chart signals that the chart rests on a query the data team has officially approved. Clicking a number, or opening the data sidebar, lets a reader check it. Claude can draw on these approved queries again when building new dashboards. They are called certified queries, a feature in beta that Team plans have on by default and Enterprise plans have off by default.